**Drafting board and committee minutes in house format**

When a board or committee meeting is coming up on a user's calendar, one part of the Corporate Legal plugin detects it automatically and requests the agenda along with any slides or pre-read materials. Its job is to draft the meeting's minutes in the user's own house format. The plugin's Claude marketplace listing describes this behavior under the component name board-minutes.